`-u` and `-H` are the sse/http options of `evaluation.py`, the script that the mcp-builder skill in Anthropic's anthropics/skills repository uses to evaluate MCP servers. `-u`/`--url` holds the MCP server URL. `-H`/`--header` holds HTTP headers in `'Key: Value'` format. Both are for the `sse` (Server-Sent Events) and `http` (Streamable HTTP) transports, where the server must already be running before the evaluation starts.

```
sse/http options:
  -u, --url             MCP server URL
  -H, --header          HTTP headers in 'Key: Value' format
```